**Q: Why would members of our org still be on an older plugin version when a newer one has already synced from Git? It never worked that way for us before.**

A change announced on December 18, 2026 can explain it. A Git-synced update to an organization-owned plugin can now wait for its content scan, and members keep the version they have while it waits. The rollout reaches organizations gradually, so the behavior may have arrived for you later than for others.

This means that two versions need to be told apart: the newest version, and the served version that members actually get. They aren't necessarily the same. Anthropic asked developers to update any Plugins API code that treats the newest version as the served one.